Permanently removing media from a customer-held Enterprise Frontier Safeguards (EFS) S3 bucket is the job of a role with just two permissions. One is `s3:ListBucketVersions`, limited by an `s3:prefix` condition to `media/*` and `safeguards-data/media/*`. The other is `s3:DeleteObjectVersion` on objects in those same two folders. Anthropic's media purge runs through it, and it can do nothing else. The CloudFormation template names the role `anthropic-efs-${RoleDigest}-media-erasure`, filling in RoleDigest, the 20 characters that make a stack's role names its own.